**Q: Do I have to host something to run the "scripts" that come with async tools in Claude Managed Agents? Who even writes them?**

The agent writes the scripts, and Anthropic's servers run them. In a Claude Managed Agents session with async tools (beta, select models), the agent can no longer call its built-in, MCP and custom tools directly. It writes a short script, and the script makes the tool calls.

This changes where results go. A tool's result is delivered to the script that made the call, and what the agent reads is the script's output. Your side still has a job: the client answers each tool call that needs a confirmation or a result from your application.